# Decision guide: an unfinished Resumable Messages turn with no usable token

With Resumable Messages (beta on Claude Platform, header `resumption-2026-10-08`), a resumption token lets a later request resume an unfinished turn. This guide covers a turn that is unfinished when you hold no token that works. Stops with `end_turn` or `tool_use` are outside it, because they have their own steps.

**Is the context window full?** Shorten the conversation and start again.

**Otherwise, choose one of three paths.**

| Path | What you send | What to account for |
| --- | --- | --- |
| Retry | An earlier resuming request, with its token and its blocks | It works only until that token expires. Later responses are discarded, and server tools can run again. |
| Start again | The request with no token and none of the turn's blocks | The turn's output must be removed from your display. |
| Ask Claude to continue | A `user` message after the complete blocks | The turn must be prepared first. |

Retrying requires that the turn already had a resuming request whose token is still alive. Starting again gives up the turn's output. Asking Claude to continue keeps the complete blocks, but on every supported model, such as claude-opus-5-5 or claude-sonnet-5-6, Claude doesn't see the incomplete block. To make that text visible, copy it into a `text` block at the end of the `assistant` message.

**Is the conversation on a message thread?** Send the full conversation in a new create request, unless your only change is adding a `user` message. If the request that adds the `user` message returns `thread_not_found`, send the full conversation in a new create request in that case too.